**Claude Code self-hosted runner: any graceful shutdown? Also, our egress proxy wants new auth per connection.**

Claude Code 2.1.238 added flags for both. For shutdown:

```bash
claude self-hosted-runner --defer-shutdown-max-min <minutes>
```

When the runner receives SIGTERM, the termination signal, it keeps serving attached sessions. After the number of minutes you specify, it parks what is left and then exits.

For the proxy, `claude self-hosted-runner` gained `--proxy-authorization-command` and `--proxy-authorization-file`. These two flags are meant for egress proxies that require a freshly issued `Proxy-Authorization` header on every connection.